**Readiness checklist before connecting a Google Cloud workload to the Claude API**

Workload Identity Federation (WIF) lets a Google Cloud workload present a Google-signed identity token and receive a short-lived Claude API access token in return. The setup consists of registering Google's issuer with Anthropic and binding a Google service account to an Anthropic service account. Four checks are worth running before anyone opens the Claude Console.

1. **Confirm that federation applies.** A team that uses Claude Models on Google Cloud (Anthropic managed) can stop here. That offering authenticates with Google Cloud credentials, and the WIF setup is unnecessary for it.

2. **Look at the attached service account.** The workload runs on Cloud Run, Cloud Functions, App Engine, Compute Engine or Google Kubernetes Engine, and it needs a user-managed Google service account attached. The Compute Engine default service account does not meet this requirement.

3. **Check Anthropic-side permissions.** Whoever performs the setup needs permission in the Claude Console to create three kinds of resource for the Anthropic organization: service accounts, federation issuers and federation rules. A federation issuer records who signs the tokens, and a federation rule matches token claims and points to the Anthropic service account.

4. **Note the issuer URL.** Google-signed identity tokens carry the issuer `https://accounts.google.com`. Anthropic validates them directly through standard OpenID Connect (OIDC) discovery, so no additional Google Cloud configuration has to be scheduled for token validation.

When the first check shows that federation is needed and the other three pass, the Anthropic resources can be created.